Privilege can be waived when a write-up of client communications travels beyond the privilege circle, and sending it outside the clinic counts. Because the write-up inherits the privilege status of those communications, a law clinic student is told to hold it in the clinic's privileged file store, mark it appropriately and settle distribution decisions with the supervisor. This notice, along with the label "[AI-ASSISTED DRAFT — requires student analysis and attorney review]", heads the intake summary produced by `/legal-clinic:client-intake` in Anthropic's claude-for-legal legal-clinic plugin.